**Our team has a self-hosted environment set up. How do I start a Claude Code cloud session on it from my terminal?**

Use the `--environment <environment-id>` flag. It creates a new cloud session that runs on the self-hosted environment whose ID you supply. You can recognize these IDs by their prefix, which is `ccpool_`:

```bash
claude -p "Fix the login bug" --environment ccpool_abc123
```

Replace `ccpool_abc123` with your environment's real ID. Two conditions apply. The flag requires Claude Code v2.1.224 or later, so run `claude update` if you're on an earlier version. It also rejects some flag combinations, so not every other CLI flag can be passed alongside it.